**Q: A dozen services get tokens from the same Kubernetes issuer as our Sign in with Claude back end. What keeps the others from passing as our app?**

Your match rules do that work. `auth.claude.com` accepts any token from the app's identity provider that matches them, so a broad rule that also covers another service's tokens lets those tokens match too. On the OAuth app's **Client authentication** tab in the Claude Console, either set a **Subject pattern**, which is matched against the token's `sub` claim, or set claim conditions under **Advanced match options**. Make the rules as narrow as your back end allows, then click **Save**. This applies to confidential clients that authenticate with a signed JWT. Signing in with Claude is a Beta Service and can change.